Amara, a principal engineer, has limited hours this week. She wants to spend them on the judgment call in a storage redesign, not on formatting and lookup. Her reviewers also get irritated when a proposal arrives with unfamiliar headings.

When she asks Claude Cowork for the design doc, she does two things. She says which parts she will write, with a line such as "I'll fill in the parts only I know." Claude then handles structure and lookup, and her time goes to the actual decision. She also gives Claude her team's RFC (request for comments) template by placing it in the working folder that Claude reads from. The output follows the template's sections and headings, so reviewers see the structure they expect.